Lessons in a language-tutoring platform are charged to each school's own Claude organization. When one school's requests start returning 402, the developer writes a parser that hunts through the response to decide between "buy credit" and "raise your limit".

The parser has nothing to find. In Linked billing, the beta Claude Platform OAuth feature that bills Claude API requests to a customer, the API can refuse a request with a 402 when nothing on the billed organization's account can pay for it. The error to look up is `linked_organization_spend_limit_reached`, and the response doesn't say whether a lack of credit or a spend limit caused the refusal.

A better message asks the school to check both. The Claude API never bills the developer instead, but the platform can resend the request at its own cost, unless Anthropic has limited it to billing customers:

```json
{
  "billing_policy": { "bill_to": "self" }
}
```